Early start is a behavior of Claude Desktop on 3P in which a new session begins while the user is typing the first message. `SessionStart` hooks and MCP servers then run even if the user never sends the message. Claude begins no turn before the user sends it. No configuration key turns the early start off, so administrators should check their `SessionStart` hooks against this case.